A plan that Claude draws up in Claude Code can change as the work proceeds: results from Claude's actions lead it to update its record of progress and its certainty about the accumulated result. How deep and broad the plan is depends partly on one setting, and Claude often opens with such a plan when that setting is higher. Lydia Hallie's "Choosing a Claude model and effort level in Claude Code" (July 7, 2026) names the setting as the effort level.